The development officer at a small community theater has been sketching funders on a whiteboard, with chance of winning along one edge and money along the other. Each time the director asks to see a subset, he erases it and starts again.

Chatting with Claude on Claude.ai replaces the whiteboard. When he asks Claude to show the tradeoffs among his grant options, a chart appears as part of Claude's answer, inside the conversation. Claude can plot the funders on a risk-reward scatter, where each dot is one funder placed by its odds and payoff. Filters narrow the chart and the accompanying table together, so both views show the same subset. Buttons turn the picture into a ranked shortlist, which gives him an ordered set of applications to bring to the director.